A critical impact on infrastructure and user security is the quality Anthropic names when describing which open-source projects can qualify for free scans by its strongest models. The decision on whether a project qualifies is made case by case. This is how eligibility works for OSS Scanner, the opt-in service for open-source maintainers that became available on Oct 8, 2026.